Since a museum added a second machine for its collection-search tools, curators report that Claude sometimes fails halfway through a conversation. The developer's server keeps session details in memory on whichever side a session began, and she also added a new route on only one machine.

Both choices clash with how a Claude Enterprise MCP tunnel behaves with several installs, where an install is one copy of the tunnel stack on a cluster or host. Any connected tunnel client can receive a request, so a request can arrive at either install. Two requirements follow. Every install needs the same routes, so the new route belongs on both machines. And each MCP (Model Context Protocol) server must accept a request for a session that started through another install, so her search server can't reject a session just because it came in by a different path.